`VIDEO_SDK_SESSION_NAME` and `VIDEO_SDK_USER_NAME` are both marked "Runtime" in the Video SDK environment variable reference of the Zoom plugin for Claude, in Anthropic's knowledge-work-plugins repository. The first is the session/topic identifier, which the app's own workflow creates. The second is the display name shown in the session, drawn from the app's user profile or context.